**Decision guide: recognizing a multi-tab TRES Finance export**

The tres-report-analyzer skill, from the TRES Finance plugin for Claude Code, tells Claude to rely first on tab names when deciding which TRES report an XLSX file holds. For workbooks with several tabs, its rules can be followed as a series of questions.

**Are `Summary` and `Inventory Reconciliation` present?** With `Running Token Reconciliation`, `Running Fiat Reconciliation`, `Historical Token Reconciliation`, `Historical Fiat Reconciliation` and `Roll Forward Reconciliation` alongside them, the file is a Ledger Reconciliation. With a `raw_data` tab of about 29 columns that includes Cost Basis columns, it is a Cost Basis Roll Forward.

**Are the tabs `By Asset`, `By Wallet`, `By Platform`, `By Position`, `Cost Basis` and `raw_data`?** Three reports look like this, and `raw_data` breaks the tie. A Previous Amount column marks Balance Trends, its absence marks Asset Balances, and Historical Balance columns (Time Capsule enabled) mark Historical Balance Format.

**Does another signature match?**

| Tabs | Report |
|---|---|
| `Summary Per Asset`, `Summary Per Year`, `Summary per Tx Activity`, `raw_data` with a Realized Gain column | Realized Gains & Losses |
| `Asset Balances - PT`, `Cost Basis`, `raw_data` | Asset Balances V2 |
| `Fiat Value Summary`, `Amount Summary By Application`, `Amount Summary`, `raw_data` | Asset Balances - Archives |
| `Overview`, `raw_data` with a Safety Check column | Asset Roll Forward |
| `Chart of Accounts Summary`, `raw_data` with Configuration Status | ERP Pre-Sync |

Files with a single `raw_data` tab have their own column rules. When no type can be identified, Claude is to tell the user and ask for confirmation of which report it is.